# Troubleshooting: Claude Tag stays silent in a Slack Connect channel

**Symptom.** Someone mentions `@Claude` in a Slack Connect channel, which is a channel your Slack workspace shares with another company, and Claude Tag posts neither a reply nor a notice. You have already turned Claude on there by setting **How should Claude work in channels with guests** to **Channel only** or **Full access**.

Claude gives no explanation in the cases below, so check each one yourself.

1. **The switch is off.** Find the **Enable Claude Tag** switch that covers the channel. While it is off, Claude doesn't answer.
2. **The scope is on Legacy.** Claude stays quiet when the scope's **Claude Tag version** is **Legacy (disabled)**. To move a channel off Legacy, open its page under **Claude's access > Channels** and set **Claude Tag version** to **New** on the **Advanced** tab.
3. **The name is blocked.** Compare the channel's name with your **Blocked channel patterns**. A match stops Claude from answering, except in some Enterprise Grid setups.
4. **The install is organization-level.** On Enterprise Grid, Claude can be installed for the whole organization rather than per workspace. With that kind of install, Claude doesn't answer in a Slack Connect channel that none of your own workspaces hosts.
5. **The sender isn't a person.** Look at who posted the mention. A message from another app, a bot, or a Slack workflow gets no reply in a Slack Connect channel, even when its text contains `@Claude`.

The fifth case needs no settings change. Claude still reads the automated message as context, so a person can reply to it with `@Claude` and a question, and Claude answers that person.